**One-time code lookup in connected apps**

One-time code lookup is a sign-in aid for Claude in Chrome tasks. When a site needs a one-time code, Claude can look for it in the user's connected apps, such as email, and then ask the user to approve it. It works in chats and Claude Cowork tasks when Claude Desktop is open on macOS or Windows. Some organizations can't use it, including those that have enabled HIPAA.